On Mei's payments team, writing code is rarely the slow part. Pull requests pile up on GitHub, and as engineering manager she spends Friday afternoons working out what keeps each one from merging. She asks whether Anthropic offers something aimed at that stage of the work.

Claude Ship is the name to look for. It is a set of agents that help get a team's GitHub pull requests ready to merge, and it has three members:

- Code Review
- PR Steward
- Claude Approvals

Claude Ship is the umbrella term, so when a colleague mentions PR Steward or Claude Approvals, they mean one agent within the set. It fits Mei's team because their pull requests are on GitHub and their goal is merge readiness.